The sandbox image in a self-hosted Claude Managed Agents environment (beta) is the developer's responsibility. Anthropic neither inspects nor verifies it, so the quality of the image and the hardening of its runtime depend on your own work. Recommended practices include dropping Linux capabilities that aren't needed, running as a non-root user, and using a read-only root filesystem.